Suppose an organization signed a 12-month capacity commitment for the Claude API and several months are left on it. Its prioritized service carries on until the contract end date. A second organization without such a contract cannot buy one, because Anthropic has stopped selling these commitments, and its route to guaranteed capacity is a conversation with sales (https://claude.com/contact-sales). The commitment in question is for Priority Tier, part of the legacy service tiers feature.